A clinic matter in another state, one governed by a particular court's local rules, or one raising a federal vs. state forum question needs its deadline checked against the governing rule with the supervisor before anyone relies on it. The reason is that deadlines, tolling, computation of time and local practice differ materially between jurisdictions and courts. That warning comes from the `deadlines` skill in Anthropic's legal-clinic plugin (claude-for-legal repository), which assumes the jurisdiction recorded in the clinic's `CLAUDE.md` settings file.